Prefill, in Messages API terms, means closing the `messages` list with an assistant turn so the model continues from it. Code migrating to Claude Haiku 5.5 from any earlier Haiku model needs to replace that pattern. The final entry should have the `user` role, as in this request:

```json
{
  "model": "claude-haiku-5-5",
  "max_tokens": 16000,
  "messages": [{ "role": "user", "content": "..." }]
}
```